**Q: Claude reads MCP resources whenever it thinks it needs them, the same way it calls tools, correct?**

That belief mixes up two primitives. In the Model Context Protocol (MCP), tools are controlled by Claude, but resources are app-controlled. Your application code decides when to fetch resource data, and it also decides how to use that data once it arrives.

Apps typically fetch resources for one of two reasons: to serve the user interface, or to add context to a conversation. Resource data can therefore reach Claude, for instance when the app adds it to a message before sending, but the app made that choice. If you want Claude to decide when something is called, build a tool.